An FAQ on a homework-planner app has two links about Claude Fable 5.1, both labeled "system doc". Parents clicking for safety information land on the wrong one about half the time, so the developer sets out to relabel them.

The links lead to different documents with similar names. The system prompt page, https://platform.claude.com/docs/en/release-notes/system-prompts/claude-fable-5-1, holds the prompt that Claude Fable 5.1 uses on claude.ai and the Claude apps. The system card, https://www.anthropic.com/claude-fable-5-1-mythos-5-1-system-card, holds safety evaluations and deployment decisions, and it covers Claude Mythos 5.1 too.

The host name is a quick check: platform.claude.com serves the system prompt, and www.anthropic.com serves the system card. She renames the card link "Safety evaluations for Claude Fable 5.1 and Claude Mythos 5.1" and the other "Prompt used on claude.ai and the Claude apps".